# Decision Guide: Does Your Question Fit Perspective AI?

Perspective AI is a Claude marketplace connector for AI-moderated customer interviews. Its listing says that it is built for customer success, product, sales and marketing teams at tech and subscription companies. These are teams that need to know why customers subscribe, stay or cancel and want that answer in days rather than a quarter. If that describes your team, match your question to one of the typical uses that the listing names.

- **Customers have cancelled and you want the reasons.** Run exit interviews with them. This use includes the fixes, ranked by revenue at risk.
- **You want to know why deals were won or lost.** Use win/loss interviews with recent buyers and lost deals.
- **You want to understand how new users get started.** Choose onboarding and activation research with new users.
- **You have an NPS (Net Promoter Score) result without an explanation.** Follow up with detractors and passives, the respondents who scored low or in the middle, to explain the score.
- **A launch is coming.** Run concept and pricing tests beforehand.
- **Your lead form only gathers fields.** Conversational intake qualifies leads instead.

The next decision is distribution. A study that Claude launches through the connector can go out by shareable link, sit embedded in your product, or be shared with participants whom you invite.